`TomlDateTime`, `TomlDate` and `TomlTime` are the classes that the run1-toml Translation Rulebook in anthropics/code-migration-kit-with-claude-code prescribes for Python's `datetime`, `date` and `time` values, together with `TomlTz`, in the TypeScript port of toml 0.10.2. They live in `tz.ts`, store the components plus the raw offset string, and produce output through `toISOString()`. The rulebook forbids using the JS `Date` as the data model, citing its mutability and millisecond precision loss.